**Zoho Payroll on Claude's marketplace**

Zoho Payroll is a connector listed on Claude's marketplace at claude.com/marketplace/plugins/zohopayroll, where an "Add to Claude" link is offered. The listing uses two names for it, the Zoho Payroll MCP Server and the Zoho Payroll MCP connector. Under the first name, it says that the server lets AI assistants manage payroll operations and employee compensation using natural language. Under the second, it says that the connector enables AI assistants to manage payroll processing and employee compensation in the same way.

The listing describes the connector's reach with four verbs and five kinds of payroll item. The verbs are create, run, track and manage. The items are pay runs, employees, salary components, payslips and reimbursements. A request to track a pay run and a request to manage a reimbursement both fall inside that stated range.

Two further abilities carry a condition. According to the listing, the connector can automate payroll workflows, and it can monitor payment and compliance status, but both claims are introduced by the words "With the required permissions." An accurate summary of the connector therefore keeps the condition attached: workflow automation and status monitoring depend on the connector having the permissions that those jobs require. All of these capabilities are claims that the marketplace listing makes about the connector.